**Where to look up arguments for an Anthropic Terraform resource**

Writing a block for `anthropic_telemetry_destination` or any other Anthropic Terraform provider resource means knowing which arguments it takes and which attributes it exposes. Both are on the resource's own reference page. The same site answers whether a resource type exists at all, since the Claude Platform docs cover only part of the provider's types while this listing includes every one. That site is the Terraform Registry, under `anthropics/anthropic`: https://registry.terraform.io/providers/anthropics/anthropic/latest/docs.